# Briefing: Reading the Report from `/seo-audit`

The `/seo-audit` skill belongs to Anthropic's marketing plugin, found in the anthropics/knowledge-work-plugins repository on GitHub. It instructs Claude to deliver an SEO (search engine optimization) audit in a fixed layout. This briefing covers the summary and the main tables.

**Executive summary.** The audit opens with 3-5 sentences on overall SEO health. They highlight the site's biggest strength and the top 3 priorities that will have the most impact, and they give one of three overall assessments: strong foundation, needs work, or critical issues.

**Keyword opportunities.** A table of 15-25 keywords follows, sorted by opportunity score.

| Keyword | Est. Difficulty | Opportunity Score | Current Ranking | Intent | Recommended Content Type |
|---|---|---|---|---|---|

The score is high, medium, or low, and it reflects search demand, difficulty, and relevance to the user's business taken together.

**On-page issues.** Each row gives a page, an issue, a severity, and a recommended fix. Critical issues directly hurt rankings or prevent indexation. High issues have a significant impact on SEO performance. Medium marks a best practice violation with moderate impact, and Low marks a minor optimization opportunity.

**Technical checklist.** Columns for check, status, and details record each result as Pass, Fail, or Warning.

**Competitor summary.** The user's site sits beside Competitor A and Competitor B, with a Winner column for keyword count, content depth, publishing frequency, backlink signals, technical score, and SERP (search engine results page) feature presence.